**Finding out why a Managed Agents agent stopped**

An agent in Claude Managed Agents (beta) can stop and wait for three reasons: its turn is over, a tool call needs an answer, or the budget has been reached. A turn is over either because the agent completed it or because you interrupted it, and both cases are reported as `end_turn`; a new `user.message` gets the agent working again. The other two causes are reported as `requires_action` and `budget_reached`. Clients read these values from `stop_reason.type` on the `session.status_idle` event.